**New here. Claude Code has both `ANTHROPIC_AUTH_TOKEN` and `ANTHROPIC_API_KEY`. Aren't they the same thing?**

No. They travel in different HTTP headers and serve different setups.

| Variable | Header sent | Use it for |
| :- | :- | :- |
| `ANTHROPIC_AUTH_TOKEN` | `Authorization: Bearer` | An LLM gateway or proxy that authenticates with bearer tokens rather than Anthropic API keys |
| `ANTHROPIC_API_KEY` | `X-Api-Key` | Direct Anthropic API access with a key from the Claude Console |

If your traffic passes through a gateway that expects a bearer token, set `ANTHROPIC_AUTH_TOKEN`. With a Console key and a direct connection to the Anthropic API, set `ANTHROPIC_API_KEY`. When both are present, Claude Code prefers `ANTHROPIC_AUTH_TOKEN`, which ranks one step higher.